# Who writes the summary in threshold compaction

Threshold compaction, a beta feature of the Claude Messages API, replaces older conversation content with a summary once a request's input tokens reach a trigger. The trigger belongs to the `compact_20260112` edit. It is 150,000 input tokens unless the developer sets another value, and 50,000 is the lowest value allowed. When the count reaches it, the API runs an internal summarization step and returns the result in a `compaction` block.

That step is performed by the model named in the request. A request sent to Claude Opus 5.6 has its summary written by Claude Opus 5.6. No option exists for handing the job to a different model, so an application cannot pair an expensive model for answers with a cheaper one for summaries.

Tool definitions introduce a known weakness in this step. If the request includes `tools`, the requested model (Claude Opus 5.6 in this example) occasionally calls a tool when it should be summarizing. The response then holds a `compaction` block with `content: null`, meaning that no summary was produced.

The preventive measure is the `instructions` setting, filled with a prompt that explicitly forbids tool calls. One suitable prompt reads:

```text
Summarize the transcript inside <summary></summary> tags. Include relevant information in the summary for continuing the task in the next context window. Do not call any tools while writing this summary; respond with text only.
```

Its last sentence addresses the failure directly, while the first two describe the summary's format and purpose. One exception limits the remedy: a message thread doesn't accept `instructions`, so this prompt cannot be supplied there.